"Unexpected exploration paths" and "missed connections" are two signals to watch for while iterating on an Agent Skill, a `SKILL.md` file with bundled files that Claude reads on demand. An unexpected exploration path means that Claude read the files in an order the author did not anticipate, which might indicate that the structure is less intuitive than the author thought. A missed connection means that Claude failed to follow a reference to an important file, so the links might need to be more explicit or prominent.